`agent.custom_tool_use` is the event by which the commerce-agents shopping agent, hosted on Anthropic's Managed Agents, makes a presentation tool call, meaning a call to a custom tool that the host app executes. The app validates the payload against `shopping_agent/tools/presentation.py` and fills in titles, prices and order data by id from its own systems, with `shopping_agent/enrichment.py` as the reference join. It then renders the result and replies with a `user.custom_tool_result`. Every call needs that reply, `present_suggestions` included, or the session waits.